**An extra copy after a first attempt that failed**

A server running on defaults after a Docker Compose upgrade of self-hosted Claude Managed Agents may be missing your settings file, and nothing warns you about it at startup. The risk applies when `keep-names.sh`, which records database and volume names, failed or never ran on the first pass. When repeating the script in that situation, also bring over `compose.config.yaml` by running `cp compose.config.yaml "<new-directory>/"` in the old Compose directory, substituting the full path of the new one.